When a request for an organization's current security control results comes back as 404, check the plan and organization type first: plans other than Claude Enterprise and Claude Console organizations get that status. Next, find out whether the claude.ai Security posture page was turned off, which blocks results even for the parent organization's key until the page is on again. If neither explains it, the 404 can still be expected behavior. The Compliance API's Security posture endpoint answers this way for some organizations that satisfy every availability condition and whose page was not turned off.